Once all the content inside a Sealed Safety Data object has outlived the retention period of up to 28 days from its request, Anthropic deletes the object, and the customer doesn't set up any cleanup. Sealed Safety Data is the encrypted store of prompts, responses, and model reasoning in the Enterprise Frontier Safeguards beta. This behavior applies on Claude Platform when a customer's own Amazon S3 bucket is the customer-owned storage, with the exception that some objects and old versions remain longer.